A logistics team removed `bash` from its shipment-tracking agent and considered the matter closed. The next day, sessions started by its deployment still ran shell commands, and so did the copy of the agent that a coordinating agent delegates to.

Version pinning in Claude Managed Agents (beta) explains this. A deployment pins a particular agent version, so updating the agent does not move the deployment. Each deployment has to be pointed at the new version.

Agents that reference the updated one behave the same way. If another agent names it in the `predefined_agents` list of `subagents` or of `workflows`, that agent keeps the version it pinned, and it must be updated too. The list is called `predefinedAgents` in Java and PHP, and `PredefinedAgents` in C# and Go.

For the logistics team, that means three steps: update the tracking agent, repoint the deployment, and update the coordinator.